**How to build a code-review agent with Claude Managed Agents in Python**

In Claude Managed Agents, an agent is a reusable object that holds a model, a system prompt and tools, and a session is one run of that agent inside an environment. The Python SDK exposes both under `client.beta`. This walkthrough assumes that `client` is an `anthropic.Anthropic()` instance and that `environment` already exists.

First create the agent. The system prompt goes in the `system` parameter. A single `tools` list carries both the built-in toolset, `agent_toolset_20260401`, and any tools of your own.

```python
import os

agent = client.beta.agents.create(
    name="Code Reviewer",
    model="claude-opus-5-6",
    system="You are a senior code reviewer.",
    tools=[
        {
            "type": "agent_toolset_20260401",
            "default_config": {"permission_policy": {"type": "auto"}},
            "configs": [
                {"name": "web_fetch", "enabled": False},
                {"name": "web_search", "enabled": False},
            ],
        },
        {
            "type": "custom",
            "name": "run_tests",
            "description": "Run the test suite",
            "input_schema": {
                "type": "object",
                "properties": {
                    "test_path": {"type": "string", "description": "Path to test file"}
                },
                "required": ["test_path"],
            },
            "permission_policy": {"type": "auto"},
        },
    ],
)
```

The second entry is a custom tool: `"type": "custom"`, a name, a description, an `input_schema` describing its arguments, and a `permission_policy` set on the entry itself.

Next, start a session that points at the agent and gives it code to review.

```python
session = client.beta.sessions.create(
    agent={"type": "agent", "id": agent.id, "version": agent.version},
    environment_id=environment.id,
    async_tools={"type": "enabled"},
    title="Code review session",
    resources=[
        {
            "type": "github_repository",
            "url": "https://github.com/owner/repo",
            "mount_path": "/workspace/repo",
            "authorization_token": os.environ["GITHUB_TOKEN"],
            "checkout": {"type": "branch", "name": "main"},
        }
    ],
)
```

Here `title` labels the session and `resources` attaches things to it. The `github_repository` entry mounts the repository at `/workspace/repo`, authenticates with the token read from `GITHUB_TOKEN`, and checks out the `main` branch. The repository belongs to the session call, while the prompt and tools were set on the agent.